A computer science student copied a Claude Code `Notification` hook, a script that Claude Code runs automatically, that returns a desktop alert in its `terminalSequence` field. It worked in a plain terminal window and went quiet once she started Claude Code inside tmux.

tmux 3.3 or later lets those OSC escape sequences through to the terminal application when its `allow-passthrough` option is on. Turning it on takes two steps. First she adds this line to `~/.tmux.conf`:

```text
set -g allow-passthrough on
```

Then she reloads the file from a shell:

```bash
tmux source-file ~/.tmux.conf
```

With the value `on`, sequences pass only from panes that tmux is showing, so the Claude Code pane has to be visible. The setting affects every program in those panes, not just Claude Code.